Ravi's launch script passes a model ID to Claude Code with `--model`, yet his session opens on something else. The model is missing from the picker, and typing its name after `/model` is rejected.

His administrator has blocked it in managed settings, either by naming it in `deniedModels` or by omitting it from an `availableModels` list with `availableModelsMatch` set to `"exact"`. Both keys require Claude Code v2.1.283 or later. A blocked model is hidden from the `/model` picker, and `/model <name>` rejects it. At startup, if `--model`, `ANTHROPIC_MODEL` or the `model` setting names a blocked model ID, Claude Code uses the Default option instead.

His hooks are affected too. A hook or background request that names a model `deniedModels` blocks, such as an agent hook's `model` field, runs on the session's model instead.